**Q: My understanding is that Anthropic scans page content for injected instructions before Claude acts on it, and that this started with Opus 4.5. Do I have that right?**

You do. Web content reaches Claude through tool results: to read a page or open an email, the model makes a tool call, and the result holds the content. Anthropic trains probes to scan those results for potential prompt injections, which are hidden malicious instructions. When a probe detects a likely attack, Claude is warned to treat the content with suspicion and, if needed, to check with the user before taking an action. Anthropic first deployed these probes with Claude Opus 4.5, and its August 2026 Claude in Chrome announcement said it had since expanded the types of attacks they cover.